**Q: I run analytics, and my recurring headache is two dashboards showing different numbers for the same metric. Does Claude Data have anything for that?**

Certified queries address this. In Claude Data, Anthropic's product formerly called Claude Dashboards, your data team can certify the queries that everyone should use, which creates certified definitions of your metrics. The purpose is to keep people from building or working on dashboards with conflicting data. Any chart built on these metrics carries a "certified" badge that shows its status. One caveat: although Claude Data itself became generally available on November 10, 2026, certified queries were in beta at that launch.